`role` is a parameter of the `get_rounds_of_funding_from_identifiers` tool, and the S&P Global funding-digest skill calls it critical. It selects whose side of a funding round the query looks at:

- `company_raising_funds` gives the company perspective: "What rounds did X raise?"
- `company_investing_in_round_of_funding` gives the investor perspective: "What did investor Y invest in?"

The skill warns that choosing the wrong role returns empty results silently, so the mistake is not announced in the response.